Yesterday Noor refactored a game server with Claude Code on a remote macOS machine, and today she wants that same conversation in Claude Desktop. Her device, the host and the saved session all use Amazon Bedrock, and she runs a release at or above Claude Desktop 6.28899.6, the minimum.

The `/resume` command brings the saved session back:

1. In **Code**, start a new session on the SSH host, in the folder the earlier session ran in.
2. Before sending anything, type `/resume` in the message box, and select **Trust workspace** if Claude Desktop asks.
3. Select a session and send a message.

The session resumes with the model and effort level that were selected when she typed `/resume`, so Noor sets both the way she wants them first. The same steps work on a Linux host.